**Just joined a company that supposedly has self-hosted Claude Managed Agents already. Do I need to request access myself, and from whom?**

That depends on whether you belong to the Claude Console organization that has it. If you're a member of an organization that already has access, sign in to the Claude Console at https://platform.claude.com and switch to that organization. Reload the page that you were viewing afterward.

If it turns out that you don't belong to an organization with access, the request goes through your Anthropic account team. Contacting them is the way to ask for access to self-hosted Claude Managed Agents.